# Choosing under a constraint: the shared file in `system` contains a secret

A Claude API conversation has been running with a shared `AGENTS.md` pasted into `system`, and the file turns out to include a secret. Which of the usual options remain?

**Keeping `system` as last sent is closed.** Ordinarily a harness can leave `system` and the opening message untouched and append new file versions as `tool_use` / `tool_result` pairs. That preserves the thinking produced since they last changed (with `"drop_block"`, which needs `adaptive` thinking, added if they changed earlier), at the price of leaving old text where Claude takes it as an instruction. A secret, injected text, or personal data that must be deleted cannot be left there. Safety and privacy come before preserved reasoning.

**`"drop_block"` alone is closed.** This value of `thinking.block_binding.prefix_mismatch_behavior` lets requests succeed, yet the affected blocks stay in stored history.

**Removal is the path.**
- Take the secret out of `system`, `tools`, and every message and summary holding it.
- Delete any compaction block containing it and start from your own summary.
- Delete `thinking` and `redacted_thinking` blocks, which can repeat the secret and cannot be inspected or edited. Here that means all of them, because the text was in `system`. For text in a message, it means those after its first appearance.

**Delivering the cleaned file.** It now belongs in a `tool_result`, which needs a file-reading tool, and adding one to `tools` is an edit as well. With a non-deferred tool already present, append the reader with `defer_loading: true` and a `tool_addition` block (beta `mid-conversation-tool-changes-2026-07-01`). Otherwise add a regular tool in the request that moves the text and strips the thinking.

Harnesses that redact sent turns routinely should redact before first sending.